How rarely can a session pause before the shorter-lived cache stops being the cheaper one? For a job triaging 20 issues on the Messages API, Anthropic's answer was close to 3% of turns on three models: a median near 3.1% for Claude Sonnet 5.5, between 3.1% and 3.2% for Claude Opus 5.5 across `medium` and `high` effort, and near 3.3% for Claude Sonnet 5. Every session's value was computed from its own turn-by-turn context sizes. This share is the break-even between the 5-minute and 1-hour prompt cache settings.